**Budget spent while one thread is still waiting**

Two conditions can hold at once in a Claude Managed Agents (beta) multiagent session: the shared spending cap has been reached, and one of the threads is waiting on a required action. Code that assumes the exhausted budget always dominates at the session level has the order backwards. The cap, which pauses threads with `stop_reason: budget_reached`, is the lower-ranked condition there. What takes precedence at the session level is the thread waiting on `requires_action`.